**Which workspace an auto-created MCP tunnel lands in**

When the setup component creates a Claude Platform MCP tunnel (research preview) on its own, the tunnel belongs to the workspace that setup is using, which is the organization's default unless told otherwise. A federation rule scoped to some other workspace calls for naming that workspace before provisioning. The variable for this is `ANTHROPIC_WORKSPACE_ID`, which takes a `wrkspc_...` value:

```bash
export ANTHROPIC_WORKSPACE_ID=wrkspc_...
docker compose run --rm setup
```